**Scheduled tasks for engagement surveys in Claude Cowork**

A scheduled task in Claude Cowork repeats engagement survey analysis every cycle. Create one by asking Claude to set it up or by opening Scheduled in the sidebar. An example request:

```
Set up a scheduled task for every Monday at 9am: if a new export is in People/engagement-<quarter>, run /org-planning against it and write the People brief and action plan to that folder.
```

Your customized /org-planning skill, from the Human Resources plugin, then runs against the newest export.